Noor added a ticketing integration to her support team's triage agent, and the scheduled job has failed to start ever since. The integration is an MCP (Model Context Protocol) server, and she can reach its host from her own laptop, so she doubts that the server is down. The deployment runs in Claude Managed Agents (beta) record why creation failed:

```bash
curl "https://api.anthropic.com/v1/deployment_runs?deployment_id=$DEPLOYMENT_ID&has_error=true" \
    -H 'anthropic-version: 2026-10-21' \
    -H 'anthropic-beta: managed-agents-2026-04-01' \
    -H "Authorization: Bearer $ANTHROPIC_API_KEY"
```

The `error.type` on her runs is `mcp_egress_blocked_error`. It means that an MCP server host used by the deployment's agent is blocked by the environment's network policy. Noor therefore compares the MCP hosts that her agent uses with the network policy of the deployment's environment, and she reads the accompanying `message` for the human-readable description.